# Access review: the `flagged_messages:read` token

**Subject.** The access token that reads a Safety Case's flagged messages through the Safety Cases API (beta) on Claude Platform. A Safety Case is a case that Anthropic sends to an organization for investigation and response.

**Who can obtain it?** The admin role in the Claude Console organization is required.

**By what routes?** There are two. A person signs in with the CLI on their own computer, or a workload uses Workload Identity Federation.

**How far does it reach?** Across the whole organization. A token obtained for a single workspace still covers every workspace in its organization, so the reviewer should not treat the workspace as a boundary.

**What can it do?** The token from CLI sign-in only reads flagged messages.

**Items to verify for a workload**

* The federation rule was created in the Claude Console with the `flagged_messages:read` scope.
* The rule matches one exact workload identity.
* The service account attached to the rule holds the admin role as well.

**Items to verify for a person**

The sign-in command is:

```bash
ant auth login --profile flagged-messages --scope flagged_messages:read
```

Its effect is machine-wide. Every client on that computer now has `flagged-messages` as its active profile, and any other request that uses this token fails. Confirm that each person ends the work in one of two ways:

| Situation | Cleanup |
| --- | --- |
| Another CLI profile exists | Run `ant auth logout --profile flagged-messages`, then switch back to the previous profile. |
| No other profile exists | Run `ant auth logout --all`. |